**My Claude Code plugin's packages are now in `~/.claude/plugins/data/<id>/node_modules`, but the MCP server script lives elsewhere. How does it find them?**

Set `NODE_PATH` in the MCP server's `env` to `${CLAUDE_PLUGIN_DATA}/node_modules`. The `${CLAUDE_PLUGIN_DATA}` variable resolves to `~/.claude/plugins/data/<id>/`, the plugin directory that survives updates, and Claude Code substitutes it in MCP server configurations:

```json
"mcpServers": {
  "telegram": {
    "command": "node",
    "args": ["${CLAUDE_PLUGIN_ROOT}/server.js"],
    "env": { "NODE_PATH": "${CLAUDE_PLUGIN_DATA}/node_modules" }
  }
}
```

This depends on the packages already being installed there. With a `SessionStart` hook that runs `npm install` in the data directory, `node_modules` exists after the first session.